**Reaching a background conversation that has not stopped**

Before v2.1.285, Claude Code refused to resume a conversation whose background session was still running, and pointed you to one of these commands:

```bash
claude attach <id>   # open the session
claude stop <id>     # or stop it first
```

From v2.1.285, Claude Code takes you into the live session itself, and the way to get there is `claude --resume` from the shell or `/resume` inside a session. Putting `--bg` on the command line changes the outcome to a background dispatch.